**What Claude for Legal contains and how its plugins are meant to be used**

Claude for Legal is a collection of legal tools that Anthropic publishes in the GitHub repository anthropics/claude-for-legal. By the count in its QUICKSTART.md, it holds 12 practice-area plugins, 5 managed-agent cookbooks and 16+ connectors. QUICKSTART.md is presented as the 60-second route to installation, while README.md serves as the full reference.

A plugin learns its user's playbook through a setup interview. It writes what it learns to a file called the practice profile, whose path includes the plugin's name:

```
~/.claude/plugins/config/claude-for-legal/<plugin>/CLAUDE.md
```

Every skill in the plugin reads from this file. The profile belongs to the user, who has three ways to change it: edit it directly, run setup again, or tell a skill to update it.

A tailored profile does not change the status of what the plugins produce. QUICKSTART.md states, "Every output is a draft for attorney review." It describes three things the plugins do in support of that review. They flag what they're unsure about, they mark citations by source, and they gate anything irreversible. The remaining duties fall to a lawyer, who reviews the draft, verifies it and takes responsibility for it. Of the plugins, the guide says: "They make that review faster; they don't replace it."